**Can I delete my refusal handling now that fallback is set up?**

*We just enabled server-side fallback (beta) on the Claude API with a few models in the chain. A teammate says refusals can't reach our code anymore.*

Keep the handler. Server-side fallback passes a refused request to another model, and that model can decline too. When all of them do, `stop_reason` is `refusal`, `content` has one `fallback` block per handover, and `usage.iterations` has its usual layout: `message` entries, then `fallback_message`.

So a `fallback_message` entry proves that a fallback model ran, not that it answered. Test the stop reason separately, as in this Python check on the parsed response:

```python
if response["stop_reason"] == "refusal":
    print("The request ended in a refusal")
```